**Finance wants to know how we get charged. What explains that for a Claude Enterprise plan?**

Point them to the Enterprise billing overview. It explains two things about a Claude Enterprise plan: how usage is metered, meaning how it is measured, and how that usage is invoiced. The overview is one of the rollout planning resources on Claude Academy's "Set up and govern Claude Code" page, alongside the deployment wizard, the enterprise admin guide, and the communications toolkit. Its scope is the Enterprise plan, so it suits an organization that is deploying Claude Code on that plan.